**Seeing what a session in the cloud produced**

A data analyst starts a Code session that runs in the cloud and asks Claude to rework several scripts. To check the results, she has been asking Claude to print each file into the conversation.

Claude Desktop v2.2553.0 (2026-09-17) added file viewing to cloud sessions in the Code tab, which makes that workaround unnecessary. The release brought three abilities:

- File links in the transcript open in the app.
- The Files pane can search the session's files.
- The Background tasks panel shows the output of background commands.

On v2.2553.0 or later, she clicks a file link when Claude mentions a script, searches the Files pane for one that wasn't mentioned, and opens the Background tasks panel to read what a long-running command has printed.